**Q: Finance wants a savings estimate for going from Claude Sonnet 5 to Claude Sonnet 5.5. Should I just quote the 87% benchmark figure?**

Don't use 87% as your forecast. That number is the drop in cost per solved task on Anthropic's SWE-bench Pro subset, a coding benchmark where Claude Sonnet 5.5 at default effort also scored about 10 points higher than Claude Sonnet 5. For most work, the stated saving is up to 30%.

The Opus family shows the same gap: Claude Opus 5 to Claude Opus 5.5 saved 78% per solved task on that subset, but 40% on typical workloads. Because the saving depends on the kind of work, the estimate to give finance is the cost per completed task you measure on your own traffic.